Sam, a systems administrator at a design agency, left full-text logging of Claude Cowork switched off. He is surprised to see colleagues' email addresses in the log stream, along with an error message that quotes a few words of someone's request.

This is expected in OpenTelemetry monitoring for Claude Cowork, the Team and Enterprise feature that exports session events to a collector. Content capture, controlled by the `otlpContentCapture` device policy, decides whether prompt text, Claude's responses, and tool inputs are sent. Three items are included whatever that setting is: user email addresses, the paths of connected folders, and API error messages. An API error message can sometimes repeat part of the request that caused it. Changing the policy won't remove these values, so if they are a concern, Sam should filter or redact them at his collector.